**Question:** My plugin already references my remote MCP server. Submitting the server to Claude's directory a second time seems redundant, so can I skip it?

**Answer:** Don't skip it. If you run a remote MCP server, always submit it to Anthropic's directory as its own MCP connector, even when the plugin bundle you're submitting already references it. A plugin bundle is listed as a plugin with its components, while an MCP connector is a listing for the server itself, submitted by URL. The connector submission is what gives your organization the connector's listing, its dashboard of server health and usage by tool, and the option to pair it with your plugin when both come from the same organization.